A pest control franchise has a sync job that, on any server-side failure, loops immediately and forever. One night it hammered the same request for hours before anyone noticed.

The job calls the Plugins API for Claude Enterprise, where `500` means an internal error and `503` usually means a temporary failure. For `503`, the right response is a retry with backoff, meaning longer waits between attempts, up to a limit that the developer sets, and only when the request is safe to repeat.

Reads, validations, served-version changes, and setting an installation setting or marketplace default are safe. An upload is different, because it might have been stored despite the error. The developer adds growing delays, picks a maximum number of attempts, takes uploads out of the automatic loop, and logs the `request_id` to quote to support.